Before sending only the newest messages on each Claude API call, a developer has several constraints to check. Part of the request stays fixed for the conversation, so a model router or a mid-conversation edit to `system` or `tools` clashes with the approach. Some API features are unsupported in this mode, and it has a separate set of errors to handle. The feature is the message thread. It is configured through the `thread` field of the request, and an SDK helper is available for working with it.